**Q: Found what looks like a bug in Claude Code. Where do I report it?**

There are two routes. The first stays inside the tool: use the `/bug` command to report the issue directly within Claude Code.

```
/bug
```

The second is to file a GitHub issue in the anthropics/claude-code repository, at https://github.com/anthropics/claude-code/issues. The repository's README offers both and says that feedback is welcome. One related detail: the README lists user feedback submitted via the `/bug` command among the feedback that Anthropic collects when people use Claude Code, together with usage data and associated conversation data.